**Team memo: keeping a shared Agent Skill in good shape**

Our sales-reporting Agent Skill, the `SKILL.md` instructions Claude uses for those queries, is now in daily use. Here is how we will improve it.

**The loop.** Two Claude instances take part. Claude B has the Skill loaded and does the work; Claude A helps us revise the Skill. Give Claude B actual tasks rather than test scenarios, and write down where it struggles, where it succeeds and where it makes a choice you didn't expect. Take the current `SKILL.md` and your notes to Claude A, review and apply its refinements, then try Claude B again on similar requests. Repeat this observe-refine-test cycle whenever a new scenario comes up.

**When a written rule gets missed.** Suppose a regional report includes test accounts although the Skill says to filter them out. Claude A might suggest making the rule more prominent through reorganization, strengthening the wording from "always filter" to "MUST filter," or restructuring the workflow section.

**Your feedback.** The Skill's author sees only their own usage patterns, so we share it and watch how teammates use it. Please answer three questions: Does it activate when you expect? Are its instructions clear? What is missing? Your answers get folded back into the Skill.

**Why we split the work this way.** Claude A spots what an agent needs, we bring the domain expertise, and Claude B exposes gaps through real use. Each change then rests on behavior someone observed instead of on assumptions.